The typed hash form of `agent:` is one way to identify an agent when `client.beta.sessions.create` starts a Claude Managed Agents session in Ruby. It has three keys: `type`, set to `"agent"`, then `id` and `version`, so both the agent and its version are named. Alongside it, the call accepts `async_tools: {type: "enabled"}` and a string under `title:`.

```ruby
session = client.beta.sessions.create(
  agent: {type: "agent", id: agent.id, version: agent.version},
  environment_id: environment.id,
  async_tools: {type: "enabled"},
  title: "Quickstart session"
)
puts "Session ID: #{session.id}"
```